**We reach Claude through Vertex AI and Microsoft Foundry. Where do I get numbers for a cost profile?**

Don't count on the Usage and Cost Analytics API by default. Its documentation does not list Amazon Bedrock, Vertex AI or Microsoft Foundry traffic, so you shouldn't assume that its reports cover those platforms. Ask first whether this traffic appears in an organization whose usage reports you hold a credential for. If it does, use those reports. If it doesn't, two other places hold the data: the `usage` objects that your application has logged, and the platform's own billing view. Either can serve as the basis of the profile.